A query like "cloudy lager" matches hundreds of threads on a home brewing forum, and the assistant's lookup tool passes every one of them to Claude. When the index is down, the tool crashes.

The tool returns `search_result` blocks, the Messages API format for citable content with a source and title. Two practices apply to custom tools of this kind. They should return only the most relevant results, to avoid context overflow, and they should return an appropriate message when a search fails. This Python function builds the `tool_result` content, with `forum_search` standing for the app's own ranked search:

```python
def build_tool_content(query):
    try:
        threads = forum_search(query)[:5]
    except Exception:
        return [{"type": "text", "text": "The forum search failed."}]
    if not threads:
        return [{"type": "text", "text": "No results found."}]
    return [
        {
            "type": "search_result",
            "source": t.url,
            "title": t.title,
            "content": [{"type": "text", "text": t.body}],
            "citations": {"enabled": True},
        }
        for t in threads
    ]
```

The cutoff of five is this app's choice, not a platform limit.